Tomás is adding a "pin a note" action to a study board that renders in Claude as an MCP App. His script already ends with a line that connects to Claude, and he has to decide whether the new code goes above or below it.

It goes above. In the script of a view, which is one rendered instance of the app's UI, call `app.registerTool` before `app.connect()`, so that the view declares the `tools` capability when it connects. In TypeScript with the MCP Apps SDK (`@modelcontextprotocol/ext-apps` 1.7.0 or later) and zod 4.2 or later:

```ts
import { App } from "@modelcontextprotocol/ext-apps";
import { z } from "zod";

const app = new App({ name: "Study board", version: "1.0.0" });

app.registerTool(
  "pin_note",
  {
    title: "Pin note",
    description: "Pin a note to the board that is open in this view.",
    inputSchema: z.object({ text: z.string().describe("The note to pin") })
  },
  async ({ text }) => {
    // update the DOM here
    return { content: [{ type: "text", text: "Pinned " + text + "." }] };
  }
);

await app.connect();
```

To add another tool after `connect()`, Tomás calls `app.registerTool` again. These app tools aren't available in every organization or conversation.